**Questions and Answers: Reports, Notes and Slide Files in Market Researcher**

These questions concern three components of Market Researcher, a plugin in the Claude marketplace: sector-overview, market-researcher and pptx-author.

*What does sector-overview create?*
It creates comprehensive landscape reports on industries and sectors. Four subjects are covered: market dynamics, competitive positioning, key players and thematic trends.

*When is sector-overview meant to be used?*
Client requests and sector initiations are among the uses that the plugin's listing gives for it.

*How does the market-researcher component differ from sector-overview?*
An industry overview is only one part of what market-researcher produces. Its sector or thematic research also contains a competitive landscape, a trading-comps spread of the peer set (a side-by-side comparison of comparable companies) and a thematic ideas shortlist.

*In what form does market-researcher deliver its work?*
The four parts are packaged as a research note, whereas the output of sector-overview is described as a report.

*Which component writes a PowerPoint file?*
That is pptx-author. It produces a .pptx file on disk, a mode that the listing labels "headless," instead of driving a live PowerPoint document.

*What setting is pptx-author intended for?*
It is meant for managed-agent sessions in which no Office app is open. In such a session the result is a file written to disk.